**Users complain about waiting; the budget is fine. Still `cost-optimize`?**

No. When response time rather than spend is the constraint on a Claude API application, use the claude-api skill's `latency-optimize` workflow, the sibling of `cost-optimize`. The choice matters because `cost-optimize` targets cost per completed task, and several of its levers make things slower. Batch processing adds latency above all, and re-running failures at higher effort does too. Pick the workflow by asking which constraint binds: dollars point to `cost-optimize`, waiting time points to `latency-optimize`. If it turns out that both matter, report seconds beside dollars for the changes you make.